**Telling a live approval from one that came too late**

Two approvals can look identical at the HTTP level in Claude Managed Agents: one for a custom tool call that is waiting, one for a call an interrupt already closed. Both requests succeed with 200. Only the first is ever repeated back by the server on the stream. For a client serving real users, the safe trigger for execution is therefore the echoed `allow` of your `user.tool_confirmation`; until it appears, hold the tool.